**Q: A colleague told me the Automox extension for Claude isn't purely chat, and that it comes with interactive screens for reviewing things like patch approvals. Is that true?**

Yes. The official Automox MCP server, distributed as a Claude Desktop Extension, exposes 14 MCP resources, and these include interactive user interfaces called MCP App UIs. The Claude marketplace listing names five purposes for them: compliance triage, patch-approval review, policy blast-radius review, remediation-apply review and RBAC (role-based access control) access certification. Patch-approval review is the one your colleague described. These resources are counted separately from the server's 133 MCP tools and its 6 workflow prompts.